Nadia runs a small landscaping design business and has a software subscription agreement to sign. Before handing it to an AI assistant, she wants to see what a finished review looks like.

Anthropic's Small Business plugin, in the GitHub repository anthropics/knowledge-work-plugins, includes a contract-review skill with a reference example for this purpose. The file is `small-business/skills/contract-review/reference/examples/flagged-summary-saas.md`, and it shows a worked sample of the skill's output. The contract in it is a made-up 18-page SaaS (software-as-a-service) Subscription Agreement on a mid-size vendor's template, governed by California law. The request that starts it reads: "Review this SaaS agreement before I sign. We're a 12-person consulting firm." Reading that file shows Nadia the kind of review the skill produces for a small firm that is about to sign.